**How to add hooks to a Claude Code plugin in nine steps**

A hook is a piece of automation that Claude Code runs when an event occurs, such as the moment before a tool call. The hook-development skill in Anthropic's plugin-dev toolkit (claude-plugins-official repository) lays out this order of work.

1. Identify the events to hook into. Examples are PreToolUse (before a tool runs), Stop (when the agent is stopping) and SessionStart (when a session begins).
2. Choose a hook type. Prompt-based hooks use LLM-driven decision making and are flexible; command hooks execute bash commands and are deterministic. The skill's advice is to focus on prompt-based hooks for most use cases and to hold command hooks back for performance-critical or deterministic checks.
3. Write the hook configuration in `hooks/hooks.json`.
4. Create hook scripts for any command hooks.
5. Refer to every file through `${CLAUDE_PLUGIN_ROOT}`, which the skill recommends for portability in place of hardcoded paths:

```json
{
  "type": "command",
  "command": "bash ${CLAUDE_PLUGIN_ROOT}/scripts/validate.sh",
  "timeout": 60
}
```

6. Validate the configuration with `scripts/validate-hook-schema.sh hooks/hooks.json`.
7. Before deployment, test the hooks with `scripts/test-hook.sh`.
8. Try them in Claude Code itself by running `claude --debug`.
9. Document the hooks in the plugin README.

Steps 1 through 5 produce the hooks, steps 6 through 8 check them, and step 9 records them for the plugin's users. Because Claude Code loads hooks at session start, any change to hook configuration requires exiting and starting Claude Code again before step 8 will show it.